An IT help-desk bot written in Python calls Claude Fable 5.2. Its developer wants Claude Opus 4.8 to take over whenever Fable 5.2 declines a ticket on policy grounds, without adding retry code.

Server-side refusal fallbacks, a Claude API beta, re-run a declined request on another model within the same call. In the Python SDK, use the beta method with the beta flag and a `fallbacks` list:

```python
response = client.beta.messages.create(
    model="claude-fable-5-2",
    max_tokens=16000,
    betas=["server-side-fallback-2026-07-01"],
    fallbacks=[{"model": "claude-opus-4-8"}],
    messages=[{"role": "user", "content": "..."}],
)
```

The `model` argument names the model that tries first, and `fallbacks` names the one that continues after a decline. Omitting `fallbacks` means a refused request stops. The parameter is rejected by the Batches API and is unavailable on Amazon Bedrock, Vertex AI and Microsoft Foundry.